Three values could stand for a party of two in a tool call: `"two"`, `"2"` and `2`. Only the last satisfies a booking system that requires `passengers: int`. A Claude model such as `claude-haiku-5-5` might produce either string form when the tool is defined without strict mode. To get `passengers: 2`, add `strict: true` to the Claude API tool definition, which enables strict tool use and its type guarantee for responses with the stop reason `tool_use`.